Design patents, marked by a `D` prefix, are not analyzed by the `fto-triage` skill in the ip-legal plugin of Anthropic's claude-for-legal repository. The skill describes their test as entirely different from the utility patent test: the ordinary observer test under *Egyptian Goddess, Inc. v. Swisa, Inc.*, 543 F.3d 665 (Fed. Cir. 2008) (en banc), which turns on overall ornamental appearance and uses no claim chart. Any design-patent overlap must be flagged as a separate workstream, then routed to the `infringement-triage` design patent branch and to design patent counsel.